Law students preparing for moot court use a study app that condenses appellate briefs with Claude. A coach reviewing one digest finds every fact correct, yet the appellant's argument gets three careful paragraphs and the word "compelling," while the respondent's gets a single line. The app's quality checklist has no place to record the problem.

Bias and fairness is a success criterion of its own for legal summarization with Claude. The summary should present an unbiased and fair depiction of the legal arguments and positions. It sits beside criteria such as factual correctness and conciseness, and the coach's example shows why it needs a separate check: accurate statements can still be arranged to favor one party.

The developer adds a checklist item asking whether each side's position is depicted fairly, and asks Claude in the prompt to describe both parties' arguments in neutral terms.